# Comparing DrugCore, GeneCore and PatentCore in the Amass Connector

The Amass Connector, a life sciences connector in the Claude marketplace, groups its data into collections called "Cores." Three of them deal with molecules, genes and patents, and they differ widely in size and in what each record carries. All figures below are those given in the connector's listing.

| | DrugCore | GeneCore | PatentCore |
|---|---|---|---|
| Holds | Harmonized drugs and molecules | Human genes | Life science patents |
| Size | 22K+, including 5,200+ approved | 42K+ | 16M+ |
| Marked Preview | No | No | Yes |

**DrugCore** is the smallest of the three by count. Its 22K+ drugs and molecules come with modality, mechanism of action, targets, development stage, synonyms, structures and ChEMBL relationships. The 5,200+ approved entries are part of the 22K+ total, not an addition to it.

**GeneCore** approaches biology from the gene side. The listing describes its 42K+ human genes as enriched with target intelligence, druggability, clinical evidence, tractability, DepMap essentiality and safety liabilities. It also carries cross-links to drugs, trials and publications.

**PatentCore** is by far the largest of the three, at 16M+ patents, and it is in Preview. It offers full-text search along with CPC/IPC classifications, patent families, assignees, inventors and chemical compounds.

Some themes recur across the three descriptions. Targets appear in both DrugCore and GeneCore, and chemistry appears in both DrugCore (structures) and PatentCore (chemical compounds). Full-text search is named only in the PatentCore description.